Which Meta ad creatives are performing best, which ones are in decline, and why the successful ones work are questions about creative performance across campaigns. A plugin in the Claude marketplace says in its listing that it addresses all three, by surfacing top performers, spotting declining creatives and helping the user see what is working and for what reason. That plugin is Motion Creative Analytics, which connects Claude to the user's Meta ad data.